Gusto, an SMB technology company, moved to Claude Code's auto mode, where a classifier screens actions instead of approval prompts, as a proactive security upgrade. Martin Emde of its AI Dev Tools team had watched permission fatigue slow the team down. As of Anthropic's August 7, 2026 article, he had kicked off 2,425 Claude Code sessions since December, with auto mode as his daily driver. Cross-repo work that used to stall on folder-access approvals runs uninterrupted, and unattended jobs, like compiling daily notes from GitHub, Slack and Jira, run on their own.